**My Owner asked me which values I need from claude.ai to deploy the MCP tunnel stack, and where to click. What do I tell them?**

Point them to **Organization settings > Tunnels** at `https://claude.ai/admin-settings/tunnels`, where they click **Create tunnel** and enter a name. Agree on that name beforehand, since it can't be changed later. Your Claude Enterprise organization must already have access to MCP tunnels.

Ask for two identifiers: the **Tunnel ID**, which starts with `tnl_`, and the **Domain**, which looks like `abc123.tunnel.anthropic.com`. Both go into your Helm `values.yaml`:

```yaml
tunnel:
  id: tnl_01...
  domain: abc123.tunnel.anthropic.com
```

You also need a connect token, plus a setup token unless you use your own certificates. Those come through your organization's secrets manager.